**HIPAA status of Claude Managed Agents**

Claude Managed Agents (beta) is not eligible for HIPAA. The status extends to all Managed Agents sub-features, GitHub access among them, meaning the feature for mounting repositories and creating pull requests. The Managed Agents data handling terms apply to three endpoints: `/v1/agents`, `/v1/sessions` and `/v1/environments`.